**Where `CLAUDE.md` and `AGENTS.md` are picked up from**

`CLAUDE.md` and `AGENTS.md` can load as instructions when a Claude Managed Agents (beta) agent in a cloud environment reads a file with `read`. The lookup covers that file's directory and each parent directory, stopping at the sandbox's working directory. Files named by `@` and a path load as well, to a depth of five references:

```
@docs/setup.md
@/etc/hosts
```

As the second line shows, the target can be anywhere in the sandbox. Disabling `read` is the only setting that stops this loading.